**New to this. What does a Claude Code cloud session actually get to see, and does it die when I shut my laptop?**

It survives the laptop closing. A cloud session runs in a cloud VM rather than on your computer, so it keeps working, and you can check on it or steer it from any device.

As for what it sees, the VM begins with a fresh clone of your repository. Claude can reach anything you've pushed to the repo, and that includes the repo's CLAUDE.md file. Whatever exists only on your machine stays behind. Before starting a long task, work out what Claude will need and confirm it's in the repository.